**I'm pretty new to scvi-tools and I've hit a problem I can't sort out on my own. Where do people usually go for help with it?**

Anthropic's bio-research plugin includes a troubleshooting guide for scvi-tools, and that guide names four places to turn, in this order:

1. The documentation, at https://docs.scvi-tools.org/
2. GitHub issues, at https://github.com/scverse/scvi-tools/issues
3. The Discourse forum, at https://discourse.scverse.org/
4. The tutorials, at https://docs.scvi-tools.org/en/stable/tutorials/index.html

Two of the four sit on the same site: the tutorials are under docs.scvi-tools.org, the domain that also hosts the documentation. The issue tracker belongs to the `scverse/scvi-tools` repository on GitHub, and the forum is at discourse.scverse.org.